Copy Any Design, WeInc's plugin for Claude, has a free part and a paid part. Making the copied site and publishing it on its weinc.app address costs nothing. Two things belong to a paid WeInc plan: using the user's own domain and removing the WeInc badge.